**How do I ask the Claude API for a conversation summary on demand?**

*New here. Do I append a user message like "please summarize" as the next turn, or is there a proper switch?*

There is a parameter for it. With on-demand compaction (beta, header `compact-2026-09-04`), put the conversation in `messages` just as it currently is and add this field to the request body:

```json
"compaction": {"type": "summarize"}
```

That call stands apart from your regular conversation turns. Its job is to produce the summary, so you make it as a request of its own, and Claude returns the summary where a reply would normally be. The user's next turn goes in a later request, after the summary block that came back.